At a design agency, operations lead Priya suspects that two of her illustrators are carrying far more work than the rest, and that output has shifted over the past quarter. She would like to ask about it in plain sentences rather than build a report.

Hubstaff's listing in the Claude marketplace names four things that the Hubstaff MCP server lets users do. They can analyze productivity trends, identify workload imbalances, surface operational insights, and interact with Hubstaff data through natural language and agent workflows.

Priya's two questions match the first two items: the quarterly shift is a productivity trend, and the uneven load on her illustrators is a workload imbalance. The fourth item covers her wish to ask in ordinary language. To try it, she opens claude.com/marketplace/plugins/hubstaff and selects "Add to Claude."